**Perceived latency**

Perceived latency is "the time a user feels until the screen does something," in the definition given by Anthropic's commerce agents guide of September 2, 2026. It is treated separately from end-to-end latency, as one of two fronts on which to make an agent fast. The authors call it especially critical in consumer-facing use cases, where any transaction friction affects checkout rates and revenue.